# Worked example: two rounds on a support assistant

A team is hill-climbing a Claude-powered support assistant: changing it round by round and scoring it on a fixed eval. The goal is higher answer quality, with latency as a guardrail, a metric that must hold. The app includes a stochastic build step that generates an artifact from the prompt being edited.

**Round 1.** Nobody has named a fix and no earlier round suggests one, so a single fresh analyzer subagent is spawned with the Claude Code Task tool. Along with traces from the train split (the cases open to reading), it receives:

- train rows of `results.jsonl`, with per-case scores on every metric
- train rows of `trajectory/scores.tsv`, the file tracking case movement across rounds
- the current prompt, which is the artifact under iteration
- the scope and off-limits list
- the target metric, here the original quality goal plus the latency guardrail

The analyzer sorts by quality, then compares low and high scorers to decide which transcripts to open. It could equally have correlated metrics or, in later rounds, hunted for cases stuck flat. Its proposal arrives with a brief rationale naming the motivating traces, saved as `v1/change.md`.

**Scoring.** The run happens a week after the baseline, so a no-change control is scored next to the candidate. Since a random build lies between the prompt and the score, the control rebuilds the artifact as well as rescoring it. The re-run also reveals how often results flip in an unchanged environment, with no extra work, and the team confirms that its keep threshold is outside that noise floor.

**Round 2.** The app's owner asks for one specific wording fix. The next change is therefore clear, the analyzer is skipped, and `v2/change.md` is written directly.